**After I reject an edit in Claude Code, the diff ignores my custom colors. I assumed `diffAdded` and `diffRemoved` covered every diff.**

They don't cover that one. Once you reject an edit, Claude Code shows a dimmed diff, and its line backgrounds have their own color tokens: `diffAddedDimmed` for added lines and `diffRemovedDimmed` for removed lines. If your custom theme omits them, they fall through to the built-in preset named in `base`. Add the pair to the `overrides` object of your theme file in `~/.claude/themes/`:

```json
{
  "base": "dark",
  "overrides": {
    "diffAdded": "#14532d",
    "diffRemoved": "#7f1d1d",
    "diffAddedDimmed": "#0b2e19",
    "diffRemovedDimmed": "#450f0f"
  }
}
```